A longtime Claude Code user compares his `~/.claude/` folder with a new hire's and spots four directories that only he has: `todos/`, `statsig/`, `logs/`, and `image-cache/`. He has been copying them to each new laptop in case something depends on them.

He can stop. `~/.claude/todos/`, `~/.claude/statsig/`, `~/.claude/logs/`, and `~/.claude/image-cache/` are legacy directories. Current versions of Claude Code do not write them, and deleting them loses nothing.

One similarly named directory deserves care. `~/.claude/todos/` is legacy, but `~/.claude/tasks/` is not: it holds his task lists, including any still in use, and deleting it loses them. He can remove the four legacy directories by hand and leave `tasks/` in place.